At a language school, Marco is building two tools against the Zoom REST API. One lets a teacher view and set up lessons as meetings. The other lets the front office schedule or change meetings for any teacher on staff. He wonders whether one permission covers both.

Zoom OAuth separates these through scopes, the named permissions an app requests. The common meeting scopes, as listed in the authentication-flows guide of the Zoom plugin in Anthropic's knowledge-work-plugins repository, are:

| Scope | Description |
|---|---|
| `meeting:read` | Read meeting data |
| `meeting:write` | Create/update meetings |
| `meeting:write:admin` | Create/update any user's meetings |

For the teacher tool, Marco requests `meeting:read` to display meetings and `meeting:write` to create or update them. The front-office tool is the one that calls for `meeting:write:admin`, because that scope covers creating and updating any user's meetings.